`az ad sp show` is the fallback in Claude's customer-managed encryption keys (CMEK) setup for Azure Key Vault when `az ad sp create --id 8635ae1a-3e5d-44e8-a4ed-e0f614466f87` exits with an "already exists" error. It returns the `id` of Anthropic's service principal for Azure CLI users:

```bash
az ad sp show --id 8635ae1a-3e5d-44e8-a4ed-e0f614466f87 --query id -o tsv
```

People following the Azure portal steps simply move on. They confirm the principal under **Microsoft Entra ID > Enterprise applications** by clearing the default application-type filter and searching for `anthropic-cmek-client-us`.